"Connect again from Claude" is the instruction to give someone whose attempt to add your connector has run too long. Redirecting them to Claude's `redirect_uri` would be pointless, since Claude rejects it at that stage, so your authorization server shouldn't send one. The rule belongs to the Claude Platform beta that lets people sign up for your product with Claude from a connector. It takes effect once more than 30 minutes have passed since you saved Claude's authorization request.